# Meeting minutes: go/no-go for turning on EFS in the Claude Console

*An illustrative record from a company that offers Enterprise Frontier Safeguards (EFS) to its customers on Claude Platform.*

**1. Organization check.** The chair asked whether the customer traffic includes protected health information (PHI). It doesn't, so the current organization stands. For the record, the team noted what a yes would have required: PHI traffic stays in the current organization without EFS, and non-PHI traffic goes to a second organization set to **Customer use**, separate from the internal one. That organization is created or linked in the Verification Portal if the portal offers one for customer use, or requested from the Anthropic account team otherwise. EFS setup and customer onboarding would then happen there after accepting the terms.

**2. Candidates.** Three existing workspaces were proposed.

- The Default Workspace: no-go, as the steps for existing workspaces exclude it.
- `archive`: no-go. It's on Legacy zero data retention (Legacy ZDR), where EFS can't be turned on. A new workspace will be created.
- `pilot`: go. It carries no traffic yet and isn't linked to one customer, which would have put it under the rules for linked workspaces.

**3. Procedure for `pilot`.** The administrator will open its **Data retention** page, select **Enterprise Frontier Safeguards**, choose our bucket for both storage settings, and save. No key is selected because we don't use one. Any question about end users gets the same answer as when creating an EFS workspace.

**4. Acknowledged consequence.** Saving permanently turns on Access Transparency for `pilot`. This is the Compliance API record of Anthropic personnel's access to our data.

**Decision:** proceed with `pilot` only.